**AWS profile name** (`inferenceBedrockProfile`) tells Claude Desktop on 3P which named profile to use for Claude Platform on AWS, and the AWS profile method needs it. Two more fields are optional. **AWS config directory** (`inferenceBedrockAwsDir`) names the folder with the AWS config and credentials files when that folder isn't `~/.aws`. **AWS CLI path** (`inferenceBedrockAwsCliPath`) takes the absolute path of the `aws` executable.